The `/pre-meeting` skill in Anthropic's Claude for Financial Advisors plugin tells Claude to build a new saved portfolio fresh in the portfolio analytics platform (for example BlackRock Advisor Center) and not to clone a previous prep. A clone would carry account structure forward, but today's holdings get re-keyed and every position re-resolved anyway. Cloning therefore costs a clone, a rename and an update, while a create costs one call. The clone tools also generate their own names, so applying the dated name would be a second write regardless.